Remote MCP (Model Context Protocol) servers, which are hosted on the internet, have one key advantage over local MCP servers, which run on the user's machine: accessibility. A local server has to be installed and configured on each device where it is used. A remote server is available from any MCP client, meaning an application such as Claude that supports MCP, as long as that client has an internet connection.